**Q: 128K output isn't enough for my report generator on Claude Mythos 5.2. Will the longer-output beta header fix that?**

Claude Mythos 5.2 is not on the list of models that support it. The header in question is a beta for the Message Batches API:

```
output-300k-2026-03-24
```

It permits up to 300k output tokens in batch requests on Claude Opus 5.5, Claude Opus 5, Claude Opus 4.8, Claude Opus 4.7, Claude Opus 4.6, Claude Sonnet 5.5, Claude Sonnet 5, Claude Sonnet 4.6 and Claude Haiku 5.5. To get a longer report this way, submit it as a batch to one of those nine models with the header set. The 128K figure for Claude Mythos 5.2 is its synchronous Messages API limit.